**Finding out where an imported server came from**

Yusuf inherits a colleague's MCP Inspector catalog, the JSON file listing the servers the Inspector connects to. Several entries were imported rather than typed, and he wants to know their origin without keeping a separate notes file.

For a server imported from its Server Card, the entry's `serverCard` field records the card's source. It has two shapes:

- `{ "kind": "url", "cardUrl" }` for a card located at a URL, held in `cardUrl`.
- `{ "kind": "inline", "catalogUrl", "identifier" }` for a card that sits inline in a catalog, recorded by `catalogUrl` and `identifier`.

The field has no default value. It holds only the source, because the card itself isn't stored. To read the card's contents, Yusuf has to follow the recorded URL rather than search the file.